**Q: I'm new to agents. I want Claude to work through a few hundred unrelated items, one at a time, in a single Python run. Won't the conversation get too long?**

It can, and this is a job for SDK-based context compaction. With the `compaction_control` parameter in the Claude Agent Python SDK (Anthropic SDK 0.74.1 or later), the history is replaced by a summary whenever token usage exceeds a threshold you configure. The Claude Cookbook tutorial published November 24, 2025 calls the feature ideal for sequential processing, where items are handled one after another, and for batch operations covering hundreds of independent items. Expect some detail to be lost in each summary, and avoid pairing it with server-side web search tools. For Opus 4.6, the tutorial recommends server-side compaction instead.